**`left_mouse_down` (Claude beta browser toolset)**

`left_mouse_down` is an action in the browser toolset of the Claude beta Messages API. It presses the left mouse button at a viewport coordinate and keeps it held. Paired with `left_mouse_up`, it performs a custom drag. Its input, `BetaBrowserLeftMouseDownInput`, has a `target` of type `BetaBrowserCoordinateTarget`, which is a point given in viewport pixels, and an optional `tab_id`.

```json
{
  "type": "tool_use",
  "id": "call_1",
  "name": "left_mouse_down",
  "toolset_name": "browser",
  "input": {
    "target": { "type": "coordinate", "x": 120, "y": 340 }
  }
}
```